Rafael's property-management tool builds each prompt from a template, a tenant's forwarded email, and maintenance logs. The manager using the tool typed almost none of it, and Rafael wants that text delivered exactly as assembled.

The TypeScript Agent SDK option `verbatimPrompts` is meant for prompt text that includes content the end user didn't type. When it is `true`, every prompt is delivered as written: the SDK sends each user message with `client_composed: true`. The default is `false`.

```typescript
query({ prompt: assembledText, options: { verbatimPrompts: true } });
```

If only some turns are machine-assembled, he should leave the option off and set `client_composed` on individual streamed messages. The option requires TypeScript Agent SDK v0.3.280 or later and Claude Code v2.1.248 or later; the Claude Code version bundled with those SDK versions meets the second requirement.